The Rust SDK for the Claude API reached public beta on December 16, 2026. It is published on crates.io as the crate `anthropic`, and one command installs it:

```bash
cargo add anthropic
```

The beta carries a stability caveat. Until the SDK reaches version 1.0, a minor release can include breaking changes.